The interim analysis methods in Anthropic's clinical-trial-protocol skill (life-sciences repository, section 9.4.6) differ by purpose. Efficacy uses a group sequential design with O'Brien-Fleming or Lan-DeMets alpha spending, maintaining overall alpha at 0.05. Futility uses a conditional power approach, stopping if conditional power is below a threshold, for example 20%. For safety, the DSMB (data and safety monitoring board) reviews unblinded data with no formal boundary. Confidence intervals and p-values are adjusted for multiple looks, and estimates are adjusted for early stopping bias if applicable.